**Code review checklist for a Zoom Meeting SDK frontend**

Use this list to compare browser code with the Pattern 3 frontend example in "Retrieve Meeting Details and Subscribe to Events", a guide from the partner-built Zoom plugin in anthropics/knowledge-work-plugins.

- **Import and preload.** The example starts as follows, and both preload calls come before initialization.

```javascript
import { ZoomMtg } from '@zoom/meetingsdk';

ZoomMtg.preLoadWasm();
ZoomMtg.prepareWebSDK();
```

- **Init options.** Check that `ZoomMtg.init()` receives `leaveUrl: window.location.origin`, with `patchJsMedia` and `leaveOnPageUnload` both set to `true`.
- **Nesting.** The example places `ZoomMtg.join()` inside the `success` callback of `init()`, and it registers in-meeting listeners inside the `success` callback of `join()`.
- **Join options.** Look for `signature`, `sdkKey`, `meetingNumber`, `passWord` and `userName`, and confirm the capital W in `passWord`.
- **Event data.** The two handlers below receive different shapes. The data for `onUserJoin` carries `userId` and `userName` directly, whereas `onActiveSpeaker` delivers an array of objects.

```javascript
ZoomMtg.inMeetingServiceListener('onUserJoin', (data) => {
  // data.userId, data.userName
});

ZoomMtg.inMeetingServiceListener('onActiveSpeaker', (data) => {
  // data: [{ userId, userName }]
});
```

- **Status codes.** A handler for `onMeetingStatus` should read 1 as connecting, 2 as connected, 3 as disconnected and 4 as reconnecting.
- **Credential.** Meeting SDK events are client-side and authenticated with an SDK signature, a JWT (JSON Web Token). The guide lists the OAuth access token as the credential for webhooks and WebSockets, which are server-side.
- **Scope.** Expect events only from the joined meeting, since the guide describes Meeting SDK events as meeting-specific. Coverage of all meetings belongs to webhooks and WebSockets, which operate at account level.